Your shell ran `ls *.py` and printed two file names; now Claude has to see them. With the Claude API bash tool, resend the user's request and the assistant message holding the `tool_use` block with input `{"command": "ls *.py"}`, keep `tools=[{"type": "bash_20250124", "name": "bash"}]` in the Python call, and add this as the third message:

```python
{
    "role": "user",
    "content": [
        {
            "type": "tool_result",
            "tool_use_id": "toolu_01A09q90qw90lq917835lq9",
            "content": "analysis.py\nprocess_data.py\n",
        }
    ],
}
```

The ID matches that of the assistant's block. This message continues the same conversation, and the block inside it is the `tool_result`.